**Is the jump from Claude Haiku 3.5 to Claude Haiku 5.5 a separate, shorter checklist, or more work than coming from 4.5?**

It's more work. Code on Claude Haiku 3.5 or Claude Haiku 3 needs everything that Claude Haiku 4.5 code needs, such as the new model ID, recounted tokens, and removal of `temperature`, `top_p`, `top_k` and assistant prefill. These extras come on top:

- If you use the `code_execution_20250522` tool, upgrade to `code_execution_20250825` or later.
- If you use the text editor tool, switch to `text_editor_20250728`.
- Handle two `stop_reason` values: `refusal` and `model_context_window_exceeded`.
- Allow for trailing newlines if your code matches tool call string parameters exactly.
- Review your prompts.

These steps are for Messages API code. Claude Managed Agents has its own steps for moving an agent to a new model.